A maintenance engineer inherits an older integration at a recipe-planning company. New code that looks up each customer's database key and signup date in Anthropic's response fails, because the nested block it expects is missing.

The cause is the beta header that the old integration sends to the Claude API's Create User Profile endpoint (`POST /v1/user_profiles`), which registers an end customer. Under the legacy `user-profiles-2026-03-24` and `user-profiles-2026-08-18` headers, the returned `UserProfile` object has no `external_user_details`. The values appear under other names at the top level:

| Value | `user-profiles-2026-03-24` | `user-profiles-2026-08-18` |
|---|---|---|
| `reference_id` | `external_id` | `external_id` |
| `onboarded_at` | not listed for this header | `external_user_onboarded_at` |

While either header stays on the request, the code reads the platform's own reference from `external_id`. The account-opening time is served as `external_user_onboarded_at` under `user-profiles-2026-08-18`.